A job that doesn't need the web can run on a Claude Managed Agents agent with built-in tools on by default and both web tools disabled. That takes `enabled: true` and the `auto` permission policy as defaults, plus `enabled: false` for `web_fetch` and `web_search`. Under `auto`, a tool call may pause until you approve it. In TypeScript, these settings form the `agent_toolset_20260401` entry.

```typescript
// inside the beta call client.beta.agents.create({ ... })
tools: [
  {
    type: "agent_toolset_20260401",
    default_config: { enabled: true, permission_policy: { type: "auto" } },
    configs: [
      { name: "web_fetch", enabled: false },
      { name: "web_search", enabled: false },
    ],
  },
],
```